**A teammate told me collaborators on a Zoom task are managed through the assignees endpoint. Is there really no separate route for them?**

Your teammate is mistaken: collaborators have their own paths in the Zoom Tasks API, grouped under a Collaborator tag. The Tasks reference in the Zoom plugin from Anthropic's knowledge-work-plugins repository lists three operations with these operation IDs:

```
GET    /tasks/items/{taskId}/collaborators            Getcollaboratorsofatask
POST   /tasks/items/{taskId}/collaborators            addTasksCollaborators
DELETE /tasks/items/{taskId}/collaborators/{userId}   removeTaskCollaborator
```

GET fetches the collaborators of a task, POST adds collaborators, and DELETE removes the one identified by `{userId}`. Copy `Getcollaboratorsofatask` exactly, because only its first letter is capitalized.